**Matching a sandbox provider to how long containers live**

A bursty Claude Agent SDK workload that creates a fresh container for each task is served well by a sandbox that is ready for its first request in under a second and bills per second. A long-running session in a persistent container can accept a slower start and fits flat hourly billing. Per-request billing is the third option that providers may use. When comparing sandbox providers, these two points are their cold-start latency and their pricing model.